Persistent learning, cross-agent collaboration and complex reasoning chains were the three areas in which one customer was said to be pushing Claude's capabilities. Anthropic's case study tied this work to the company's growth toward millions of what it calls NFAs. The customer was ChatAndBuild, which lets people create AI applications in natural language without code.